The Claude for Manufacturing plugin's data foundation is a folder, not a connection to the MES. It is the place where the plant's existing scheduled exports land on a predictable path and cadence. During onboarding, Claude is to ask where the exports land, list what is actually there, identify each file with the user's confirmation, and record each file's refresh cadence and coverage window.